Code that reads an RBAC Group's member list from the Claude API handles three top-level values: an array holding the members, a boolean about remaining results, and a pagination token that can be null. Their names are `data` (containing `RBACGroupMember` objects), `has_more` and `next_page`. Together they form the response of List RBAC Group Members, called as `GET /v1/organizations/rbac_groups/{rbac_group_id}/members` and restricted to Claude Enterprise organizations.